Picture a chat interface with a stop button that calls `abort()` on a `client.messages.stream()` stream. If the app logs every `APIError` as a Claude API failure, those deliberate stops end up in the log as well. The Anthropic TypeScript SDK throws an error for the cancellation, and that error passes an `APIError` check even though the connection did not fail and the API returned no error response. Aborting via an `AbortSignal` in the `signal` request option has the same result. The class in both cases is `APIUserAbortError`.

```typescript
const stream = client.messages.stream({
  max_tokens: 1024,
  messages: [{ role: "user", content: "Tell me a long story" }],
  model: "claude-opus-5-6"
});

stream.abort(); // leads to APIUserAbortError
```